**Opaque tokens: the rule for MCP cursors**

"Opaque token" describes how a Model Context Protocol (MCP) client MUST treat a pagination cursor, the string that represents a position in a list's result set. Under the 2026-07-28 specification this rules out making assumptions about the cursor's format, attempting to parse it, and attempting to modify it. A value received in `nextCursor` is simply sent back unchanged as `params.cursor`.